Claude Platform's user profiles feature links API requests to the individual end customers they were made for. It is intended for businesses that serve such customers: platforms, gateways, and resellers of API access. The business registers each customer once through the Claude API's `/v1/user_profiles` endpoints and then attaches the resulting `uprof_` ID to that customer's requests. With those requests attributed, a safety enforcement action can apply to the one customer involved instead of the entire organization. Requests sent without a profile aren't attributed to any customer.